Each analyst at a consulting firm should sign in to AWS as themselves from inside the desktop app, and the help desk lead doesn't want to install the AWS CLI on two hundred machines. He fills in the sign-in settings on a Bedrock Mantle test profile and nothing changes.

In Claude Desktop on 3P (the app running on a third-party inference provider), `inferenceBedrockSsoStartUrl` turns on in-app AWS sign-in with no AWS CLI needed. It is a string, available since version 1.6259.0, shown as **AWS SSO start URL**. It is set together with three companions: `inferenceBedrockSsoRegion`, `inferenceBedrockSsoAccountId` and `inferenceBedrockSsoRoleName`.

His test did nothing because the Bedrock Mantle provider ignores every `inferenceBedrockSso*` key and authenticates with a bearer token only. Per-user IAM Identity Center authentication calls for the standard Amazon Bedrock provider, so he switches to it and sets all four keys.